**Q: A friend sent me a random MCP server binary to try with my Rust client. Any security basics I should know before I point the client at it?**

The Rust version of the Model Context Protocol (MCP) "Build an MCP client" tutorial lists three security practices, and one applies directly: connect only to trusted servers and executable commands. The client starts whatever command you give after `cargo run --`, so decide whether you trust that binary before running it.

The second practice covers your credentials. Store API keys such as `ANTHROPIC_API_KEY` securely in a `.env` file or in the environment. The third covers what servers send back. When a tool declares an output schema, validate its structured results against that schema, as the tutorial's client does for the tools it executes.